# Migration note: from `includeCoAuthoredBy` to `attribution` in Claude Code

`includeCoAuthoredBy` is the older Claude Code switch for git attribution. It is a Boolean, allowed in any settings file, and it defaults to `true`, under which Claude Code adds the commit trailer and the pull request attribution text. It has been deprecated since v2.0.62, when `attribution` replaced it.

## Before

```json
{
  "includeCoAuthoredBy": false
}
```

Claude Code still honors this and leaves out both the commit trailer and the pull request text. The Boolean treats the two as one unit.

## After

`attribution`, also valid in any settings file, separates the parts. Its object has a `commit` string, a `pr` string and a `sessionUrl` Boolean. Without the setting, commits get a git trailer such as `Co-Authored-By` and pull request descriptions get plain text. The version below swaps in custom commit text, removes the pull request attribution and drops the session link:

```json
{
  "attribution": {
    "commit": "Generated with AI\n\nCo-Authored-By: AI <ai@example.com>",
    "pr": "",
    "sessionUrl": false
  }
}
```

## How the two keys interact during the move

| `attribution` sets | `includeCoAuthoredBy: false` | Result |
| :- | :- | :- |
| Neither `commit` nor `pr` | Honored | No commit trailer, no pull request text |
| `commit` only | Ignored | Your `commit` value, default pull request text |
| `pr` only | Ignored | Default commit trailer, your `pr` value |
| Both | Ignored | Your values for both |

A partial migration can therefore bring default text back. If the old file suppressed both lines and you now set only one string, set the other to `""` to keep it suppressed.